**JSON waypoints in the clinical-trial-protocol skill**

JSON waypoints are one of two saved-file formats used by the clinical-trial-protocol skill in Anthropic's anthropics/healthcare repository, the other being markdown. A waypoint is a file in the `waypoints/` directory that stores the workflow's data. Steps 0 and 1, which initialize the intervention and research similar protocols, write theirs in JSON. The skill describes these files as structured data for programmatic access, small in size (1-15KB), and easy to parse and reference.